# Worked example: streaming and cancelling a tool call over MCP Streamable HTTP

A client calls a slow tool on a Model Context Protocol (MCP) server that sits behind nginx. Both sides use the Streamable HTTP transport at revision 2026-07-28.

The client POSTs a `tools/call` request to the server's MCP endpoint, `https://example.com/mcp`. It must list both supported content types, and it must also attach MCP's request metadata headers, which are left out of this excerpt. (Header requirements for notification POSTs are undefined in this revision, but this POST carries a request.)

```http
Accept: application/json, text/event-stream
```

The server answers with a Server-Sent Events (SSE) stream scoped to the request:

```http
Content-Type: text/event-stream
X-Accel-Buffering: no
```

Servers should send the second header whenever they initiate an SSE stream. It instructs nginx and similar reverse proxies to turn off response buffering, so each `notifications/progress` event reaches the client immediately. Had the server omitted it, the proxy might have collected messages first, delaying them and possibly breaking real-time delivery.

Halfway through, the user presses a cancel button. The client closes the SSE response stream and sends nothing further, because closing the stream is the cancellation signal on this transport. It does not POST `notifications/cancelled`. That message, the only client-sent notification in the core protocol, belongs to the stdio transport alone.

The client also cannot reconnect with `Last-Event-ID` to continue the stream where it stopped. Revision 2026-07-28 does not support resumable SSE streams through `Last-Event-ID`.